**`file_expired` in the Claude Files API**

`file_expired` is an error code that the Claude Files API returns with HTTP status 404. It indicates that the file's `expires_at` has passed, which means the file's content is no longer available.

```
error_code: "file_expired"
```

Among the three documented Files API error codes, it is the one with status 404.